`${CLAUDE_EFFORT}` is a placeholder that a Claude Code skill can include in its content to reference the current effort level. Support for it shipped in Claude Code 2.1.120 on April 28, 2026. A skill author writes the placeholder exactly as shown, with the dollar sign and braces, at the point in the skill's text where the effort level is needed.

```text
The current effort level is ${CLAUDE_EFFORT}.
```